The Zoom plugin's macOS Meeting SDK versioning reference comments on the changelog that comes in the SDK package, noting that it is based on external links. For that reason the reference tells developers to maintain local upgrade notes that record exact behavior changes. The Zoom plugin is a partner-built plugin for Claude in Anthropic's knowledge-work-plugins repository.